**Anatomy of a progress update block**

A progress update (Claude API beta, on models such as Claude Opus 5.6) is Claude's note before a tool call, delivered as a `thinking` block of its own with its own `signature`. This one introduces a `read_file` `tool_use` block:

```json
{
  "type": "thinking",
  "thinking": "Tokens in auth.py last an hour. Checking whether session.py refreshes them.",
  "signature": "Es8CCkYICxIM..."
}
```

Updates do not depend on interleaved thinking. They appear with it or without it, and one response can contain both.